Moving a Python integration from plain page retrieval to code-based filtering of fetched content is a matter of changing the tool's `type` string. There is no need to declare code execution as a second tool, since the Claude API enables it automatically for such a request:

```python
tools=[{"type": "web_fetch_20260318", "name": "web_fetch"}]
```

Any web fetch version from `web_fetch_20260209` onward would also work. What this turns on is called dynamic filtering. It requires Claude Mythos Preview or a Claude 4.6 or later model, and Azure-hosted Microsoft Foundry deployments cannot use it because they are limited to the basic version.